Captions for a stock photo library come from a Ruby job that begs Claude to "answer in JSON only" and then cuts the reply apart with regular expressions. The developer wants an object with named fields instead.

Structured outputs, a stable Claude Platform feature that gives Claude a schema for its reply, covers this in three moves with the Ruby SDK. First, describe the shape in a subclass of `Anthropic::BaseModel`. Second, hand that class to `client.messages.create` as `output_config: { format: Output }`, next to `model`, `max_tokens` and `messages`. Third, read `message.parsed_output`.

```ruby
class Output < Anthropic::BaseModel
  required :caption, String
  optional :location, String
end

message = client.messages.create(
  model: Anthropic::Model::CLAUDE_OPUS_5_6,
  max_tokens: 1024,
  messages: [{ role: "user", content: "Caption this: fishing boats at dawn in Porto" }],
  output_config: { format: Output }
)

message.parsed_output
```

The last line returns an `Output` instance, so the regular expressions can be deleted. The example runs on Claude Opus 5.6.